A small container at a sewing-pattern marketplace runs out of memory whenever it loads the full output of a 70,000-item bulk Claude job. Adding more RAM looks like the only option.

Streaming is the recommended approach. Results from the Message Batches API, which processes Messages requests asynchronously, can be large, so read them as a stream and avoid downloading everything at once. In the Python SDK, `client.messages.batches.results()` reads the results file in memory-efficient chunks and yields one result at a time. A `match` on the result type then routes each case:

```python
import anthropic

client = anthropic.Anthropic()
batch_id = "msgbatch_01HkcTjaV5uDC8jWR4ZsDV8d"

for result in client.messages.batches.results(batch_id):
    match result.result.type:
        case "succeeded":
            print(f"Save {result.custom_id}")
        case "errored":
            print(f"Inspect {result.custom_id}")
        case "expired":
            print(f"Never sent {result.custom_id}")
```

Results arrive in any order, so `custom_id` is what links each one to its pattern.